A user sends a message, the connection drops, and on reconnect that message sits in the Claude Managed Agents history still waiting its turn. Recording its ID as seen would be a mistake: the stream sends the event after the agent processes it, and a dedupe check on ID would then discard that delivery. The client should neither handle nor record the entry. Waiting entries in `events.list()` results are recognizable by an empty `processed_at`, which TypeScript code tests with `if (!event.processed_at) continue` ahead of adding anything to the seen-ID set.